**Checking that an MCP server's resources work**

After defining resources (endpoints that expose read-only data to clients) on a Model Context Protocol (MCP) server written with the MCP Python SDK, a developer can try them out in a web interface. With the server code in `mcp_server.py`, run:

```
uv run mcp dev mcp_server.py
```

Once that command has started the server, open the web interface. The tool used for this testing is the MCP Inspector.